**If I write twenty long Skills, is Claude carrying all twenty documents in its context on every request? That was my understanding, and it put me off.**

No. For an agent on the Claude API, a skill is a folder containing a `SKILL.md` file, and by default only the skill's description occupies context. Twenty skills means twenty descriptions. Claude reads a full `SKILL.md` when the task calls for it, so a request to draft release notes brings in the release-notes skill while the other nineteen remain as descriptions.

That load-on-demand behavior is the purpose of Skills: they hold task-specific instructions that Claude should load only when relevant, which keeps the agent's fixed context small.